**I've done payroll for years and would like to approve all the timesheet flags in one go. Will plan-payroll allow that, and does it count the invoices it chased as money in the bank?**

Neither, by design. The plan-payroll skill in Anthropic's Small Business plugin tells Claude not to batch the anomaly review. The rule is one decision per person per issue, so the flags that `payroll-prep` raises are walked separately instead of being folded into a single "looks good?", since each one is a person's pay. On the invoices, Claude is told not to promise expected collections as though the cash had landed. Money that reminders are expected to bring in is projected, and it has to be labeled as projected.